**Q: Can someone show me a curl for updating a Managed Agents memory store on Amazon Bedrock? I can't figure out how to authenticate.**

The request is signed with AWS SigV4 using your AWS credentials, which curl handles through `--aws-sigv4` and `--user`. For this beta endpoint:

```bash
curl https://bedrock.$AWS_REGION.amazonaws.com/anthropic/v1/memory_stores/$MEMORY_STORE_ID \
    -H 'Content-Type: application/json' \
    -H 'anthropic-version: 2026-10-21' \
    -H 'anthropic-beta: managed-agents-2026-04-01' \
    --aws-sigv4 "aws:amz:$AWS_REGION:bedrock" \
    --user "$AWS_ACCESS_KEY_ID:$AWS_SECRET_ACCESS_KEY" \
    -H "x-amz-security-token: $AWS_SESSION_TOKEN" \
    -d '{}'
```

Your region goes in both the hostname and the signing string, the access key ID and secret go in `--user`, and the session token travels in `x-amz-security-token`. The `{}` body is a starting point: add `name`, `description` or `metadata`, all optional, to make a change. Set `MEMORY_STORE_ID` to a `memstore_...` ID that isn't archived.